**Python package installs in Claude Science**

Claude Science, a beta feature that you turn on in Claude on a paid plan, applies a waiting period to some Python installs. Those installs pass over any release on PyPI, the Python package index, that is less than seven days old. The reason is hijacking: a brand-new release could have been tampered with. The rule has two visible effects. Sometimes you receive an earlier version of the package than the newest one, and sometimes the install fails outright.

The wait can be lifted for a single release. If your analysis depends on something published within the last seven days, ask Claude to install that exact version without waiting. Do this only for a release that you trust.

A related message appears when the age check itself can't be done. If `pip` reports that an index `does not provide upload-time metadata`, it has no way to tell how old that index's releases are. The remedy is to ask Claude to retry the install.

A different kind of install failure is specific to Macs. When you use **Run directly on this Mac** or remote control, code runs in a sandbox that blocks some file names used by Mac apps. There, `pip` may be unable to install certain packages, PySide6 being one example, and fail with `Operation not permitted`. In that case, ask Claude to add the package with its packages tool instead.

The wording of the failure therefore tells you which request to make: an exact version for a trusted release that is too new, a retry for missing upload-time metadata, and the packages tool for `Operation not permitted` on a Mac.